Kwame, an operations lead, learns the evening before that two of his in-person meetings have no room and a remote one has no way to dial in. Normally he would open each invitation and edit it himself.

Claude in Chrome, the browser extension that lets Claude click and type on sites for him, can book rooms and add video links directly to the events in Google Calendar. After Claude has reviewed tomorrow's meetings and listed what is missing, Kwame reads the suggested fixes and approves the changes. He can state a preference in the same reply:

```
Yes, book those rooms and add the Meet link. Use a room on the 6th floor if available—that's where I sit.
```

He needs to be logged into Google Calendar and Gmail in Chrome, with both open in tabs.